# How to Find AI Champions, Following DoorDash's Approach

DoorDash uses the internal name "AI champions" for people who lead AI adoption within their own domain. Co-founder and CTO Andy Fang described the practice to Boris Cherny, creator of Claude Code at Anthropic, in an Office Hours interview. These steps summarize what the two said.

1. **Avoid picking the workflow from the top.** Cherny argued that a top-down order to automate something may select the wrong workflow or the wrong person. When everyone is free to experiment, he said, people automate things that leaders might not even have known were bottlenecks.
2. **Hand out the tools and watch.** Fang said DoorDash's mindset is to give people the tools and see who naturally picks them up.
3. **Listen for enthusiasm.** The most "AI-pilled" people tend to find the work fun, Fang observed, and cannot help sharing it with peers, for example in Slack channels. He said finding a champion had not been that hard, especially on the non-technical side.
4. **Name a champion for each domain.** DoorDash was trying to identify champions in areas such as sales, marketing, operations and support, drawn from people who organically become prolific with the tools.
5. **Give the champion a job.** Fang asks champions for the big pain points in their domain. He then asks them either to streamline that workflow using agents or to make coworkers more efficient through a shared set of skills.
6. **Have people write things down.** In his advice to engineering leaders, Fang urged them to encourage the sharing of written artifacts, in his opinion the most scalable way to distribute learnings. A byproduct is a set of artifacts that agents can read.